Two engineers at an insurance software vendor work on the same Terraform repository. One already declares the team's analytics workspace. The other, wanting to attach a storage bucket to it, starts writing a second block for that same workspace with a newer resource type and plans to keep both.

That is the wrong approach in the Anthropic Terraform provider. `anthropic_beta_workspace`, added in version 0.2.0 (2026-12-15), manages the same workspaces as `anthropic_workspace`. The two types are two ways of describing one set of objects, so each workspace should be managed with only one of them.

Because attaching external storage uses `inference_data_privacy` on `anthropic_beta_workspace`, the engineers should move the analytics workspace over to that type and stop managing it as `anthropic_workspace`. The documentation page for `anthropic_beta_workspace` explains how to move a workspace over.